# Worked example: finishing a checkout form with Claude Code

A developer has asked Claude Code to rework a checkout form and dislikes the second attempt. She types `/rewind`, which can return the conversation, the code, or both to a previous point, and goes back to the first version. `/undo` or `/checkpoint` would have done the same, and the command also offers to summarize from a selected message.

With the code restored, she runs three commands in turn:

```
/simplify
/review high --fix --max-findings 5
/run
```

`/simplify` is a skill that sends four review agents over the changed code in parallel. Between them they cover reuse of existing helpers, simplification, efficiency, and level of abstraction, and the fixes are applied. Correctness bugs are outside its scope, which is why the second command follows.

`/review` accepts the same effort levels and flags as `/code-review`, the command for finding bugs. Her `high` is one of six levels: `low`, `medium`, `high`, `xhigh`, `max`, and `ultra`. `--fix` applies the findings. `--max-findings` takes a number, `all`, or `default`. The flags she left out are `--comment`, `--include-nits`, and `--include-pre-existing`.

Passing tests do not show her the form in action, so she finishes with the `/run` skill, which launches and drives the project's app to show the change working. Earlier she ran `/run-skill-generator` in this repository. That skill wrote a per-project skill teaching both `/run` and `/verify` how to build, launch, and drive this app from a clean environment.